After months of experimenting, a freelance grant writer has lost track of which add-on workflows Claude can draw on, and one of them keeps shaping drafts in a way she no longer wants. Her skills list in Claude answers both problems. Skills are packages of specialized knowledge and workflows, and the list holds all of hers.

In it she can see Anthropic skills, which Anthropic creates, tests, and maintains, alongside the custom skills she uploaded. Each entry comes with a brief description of what it does and when it was enabled or uploaded. Next to every skill is a switch that toggles it on or off. She flips the switch on the unwanted one, and since disabled skills aren't available to Claude, it stops influencing her drafts.